The founder of a two-person travel startup, Kofi, runs an itinerary agent whose history is periodically boiled down into a recap. He would rather not pay his main model to write those recaps.

SDK-based context compaction in the Anthropic Python SDK (0.74.1 or later) lets a different model do that job. Compaction replaces the conversation history with a summary when token usage passes a threshold, and the `model` key of `compaction_control` selects a faster or cheaper model to generate the summary. The Claude Cookbook of November 24, 2025 shows this setting for `tool_runner`:

```python
compaction_control={
    "enabled": True,
    "model": "claude-haiku-4-5",  # Use Haiku for cost-effective summaries
}
```

Summarizing with a cheaper model is one of the two reasons to choose SDK-based compaction; running an older model is the other. Server-side compaction is the general recommendation for Opus 4.6.